**Isolating and limiting a hosted agent**

A team deploying the Claude Agent SDK may want the agent's processes isolated, its resources capped, its network access controlled, and its filesystem ephemeral. There are two ways to obtain such an environment. The team can run software like Firecracker, gVisor, or Docker itself, which is the self-hosted route, or it can let a sandbox-as-a-service provider operate the infrastructure. Either route delivers what is known as container-based sandboxing.